Objects with empty or missing `properties` are a pitfall in Claude structured outputs. The Claude API accepts them, but `{}` is the only value Claude can return for such an object. The Python and TypeScript SDKs produce this shape when they convert a `dict` field or a `z.record()` field, since those types name no keys. Some rules differ on Claude 5.5 and earlier models. A keyless object schema looks like this:

```json
{
  "type": "object",
  "properties": {},
  "additionalProperties": false
}
```